Before her team installs anything, Dana, an operations lead at a marketing agency, wants to know who is behind a plugin and whether anyone has checked that the developer is who it claims to be.

On the Claude marketplace, HireOtto Marketing Skills carries the Verified developer tier. That label means the plugin comes from a developer whose identity Anthropic has verified; here the developer is HireOtto. The tier is a statement about the developer's identity.

Dana can also see where the plugin sits in the catalog: HireOtto Marketing Skills is filed under two categories, Marketing and APIs. So when she writes up the request for her team, she can note the maker (HireOtto), the tier (Verified, identity confirmed by Anthropic) and the categories (Marketing, APIs).